**Porting a `TracingTransport` wrapper to `anthropic` 1.x**

`class TracingTransport(httpx.BaseTransport)` is a typical transport wrapper: a project's own class that sits around a real transport and delegates to it. To use it with the `anthropic` Python SDK 1.x, two places change to `httpx2`, the SDK's HTTP library: the base class and the inner transport.

```python
import httpx2

class TracingTransport(httpx2.BaseTransport):
    def __init__(self):
        self._inner = httpx2.HTTPTransport()
    # delegating logic unchanged
```

Editing the class line alone is incomplete. With the inner transport left on old `httpx`, the SDK is handed `httpx.Response` objects.